To check whether a diff does what was agreed, a pull request review needs a record of the agreed plan. In Claude Academy's AI-native SDLC playbook, the PR review play of the Deploy stage compares the diff with such a record, which also joins the audit trail. The engineer creates it by taking the plan approved in Claude Code plan mode and committing it under the name `plan.md`.